A PDF that is available at a public URL, such as a catalog or a report, can be imported from Claude to become a new collection on Flipsnack, the digital flipbook platform. Importing the file from that public address is the way new collections are made with the Flipsnack connector in the Claude marketplace. The user must be an admin of a Flipsnack workspace with a paid plan.